To keep a sports-statistics agent brisk, its developer plans to have the harness (the application code that runs the tool loop) tack "elapsed time" onto the end of every box-score lookup returned to Claude.

The plan adds a signal, a count that the model can see and pace itself to. A last-call message is another example. Signals carry a risk that varies by model: some Claude models read harness text inside a tool result, or straight after one, as a possible prompt injection, meaning an instruction smuggled in through content.

Before adding any signal that the model sees, the developer reads Anthropic's migration guidance for the exact model being called. For the clock, the preferred form is a new message appended after the newest user message, sent as a mid-conversation system message where the model accepts one. Earlier content is never rewritten, so the cached prefix still matches.